`API Error: an image in the conversation could not be processed and was removed.` is a line Claude Code prints when the API refused an image in the conversation. An image over the API's size or dimension limits is one example of what triggers it. Resizing images before pasting them helps, and if the line keeps returning, update Claude Code, because older versions could repeat image errors.